**Q: I'm bringing my own eval to the "Picking the Right Model" live exercise. I heard I don't have to copy the skill into my repo if I'd rather not. True?**

Yes. Option A of this Code with Claude workshop exercise gives two routes: copy `.claude/skills/eval-audit-and-sweep/` into your eval's repo, or launch Claude Code from the workshop folder and `--add-dir` your eval. Then paste the suggested prompt:

> Use the eval-audit-and-sweep skill on this repo. Skip the audit and go straight to the sweep. Find the eval entrypoint, patch in the thinking and effort knobs, confirm the model list and trial count with me, then run the full grid and generate the plots.

The prompt has Claude check the models and trial count with you before running the grid.